Section 7.1 of the NIH/FDA clinical trial protocol template bundled with Anthropic's clinical-trial-protocol skill asks authors to describe the efforts that will be made to continue following participants who discontinue the study intervention but remain in the study. It states that reasonable efforts must be made to undertake protocol-specified safety follow-up procedures. Those procedures are meant to capture adverse events (AE), serious adverse events (SAE) and unanticipated problems (UPs).